Two services at a pet-care advice company stream answers from Claude Haiku 5.5, one in Java and one in Go, with the same backup model configured. On a refusal, the Go service sometimes switches models, while the Java service never does.

Both use client-side fallback, the beta SDK middleware that retries a refused Messages API request on the next listed model. The difference comes from Claude Haiku 5.5, whose refusals carry no credit token. Without one, the Java, C#, Ruby, and TypeScript SDKs never retry the refusal in a stream. The Go, Python, and PHP SDKs do retry it, but only before any output has been produced.

A streamed Claude Haiku 5.5 refusal can therefore reach the app in any of the seven languages. Both services should check the stop reason on the final message and handle a refusal themselves when the middleware didn't retry.